**Q: I keep hunting for the folder where the course chatbot saves its PDFs and spreadsheets. This is the MCP project in Claude Academy's "Claude with Amazon Bedrock". Where on disk do they live?**

They aren't on disk. Every document in that CLI chatbot project, including the PDFs, spreadsheets, text files and markdown files, is stored in memory. The documents are a fake collection, and keeping them in memory is a deliberate choice that makes the project simple and keeps attention on Model Context Protocol (MCP) concepts. The project's MCP server works with this in-memory collection through its two core tools, one that reads document contents and one that updates them.